A customer success manager preparing for a difficult account call wonders whether anyone in her role has had useful results from Claude.

Anthropic's Claude product overview quotes Sarah Caruthers, Senior Customer Success Manager at HubSpot. She said she gave Claude a call transcript and a couple of knowledge-based articles, and of the first output she said, "It genuinely felt like it was my voice." She felt she was working with a strategic partner.

Caruthers also described a hospitality business that was struggling with revenue and looking for cost savings. By her account, Claude took the historical reporting and identified the best-performing weekends and those not performing as well. She called that work "so far beyond my typical role as a CSM," and said customers tell her it is the best conversation they have had with HubSpot.